Since Mei let Claude speak up on its own in her architecture firm's project channel, it has started responding to posts about meeting times. A colleague grumbles about the clutter, and Mei considers shutting the behavior off altogether.

The first thing to try in Claude Tag is more specific guidance. Untagged replies, the ones Claude posts without an @-mention, can be narrowed with a message in the channel:

```
@Claude answer questions about our decisions and the work we're doing. Skip scheduling.
```

This refines what Claude responds to through the channel's notes, and Claude confirms the change. It names what to pick up as well as what to skip. If the channel is still too noisy afterward, Mei has other options: she can turn off the channel's Respond automatically setting, which applies to everyone, or quiet a single thread with `!mute`.